**Reading one recorded change to a memory**

When you hold the ID of a specific entry in a memory's history and want to look at that entry alone, send a GET request to `/v1/memory_stores/{memory_store_id}/memory_versions/{memory_version_id}` on the Claude API. What comes back is a single object of type `BetaManagedAgentsMemoryVersion`, describing that one change and its author. This operation is named Retrieve a Memory Version, and it is part of the beta memory store endpoints.